**Before and after: an end-of-task summary from Claude Fable 5**

Two invented summaries of the same job show what a brevity instruction should change.

*Before:* "I considered three approaches to the date bug. The first would replace the parser. The second would wrap it. To understand the third, some history of the module is useful..."

*After:* "The date bug is fixed and its unit tests pass. One integration test still fails, and its output is below. I skipped the benchmark step."

The first version shows habits that an unsteered Claude Fable 5 can fall into, especially at higher effort settings: surveying options that it will not pursue and explaining root causes at length. Heavily structured PR descriptions and comments narrating the next line of code belong to the same family. Instruction following on Claude Fable 5 is good enough that a brief instruction steers most behaviors, so one short request works as well as a list of those patterns:

```text
Lead with the outcome. Your first sentence after finishing should answer "what happened" or "what did you find": the thing the user would ask for if they said "just give me the TLDR." Supporting detail and reasoning come after. Being readable and being concise are different things, and readability matters more.
```

The rest of the brevity prompt explains how to shorten: drop details that would not change the reader's next step. Fragments, abbreviations, jargon and arrow chains like A → B → fails are ruled out.

The second summary also obeys a faithful-reporting instruction. Verified work is stated plainly without hedging, a failing test comes with its output, and a skipped step is called skipped.